**`applies_to_all_workspaces` decides whether `workspace_ids` counts**

On a federation rule in the Anthropic Terraform provider, `true` enables the rule in every workspace regardless of the `workspace_ids` list. In that mode, creating or destroying an `anthropic_federation_rule_workspace`, or enabling or disabling the rule for a workspace outside Terraform, merely edits the list. Restricting the rule takes two arguments changed in a single apply:

```hcl
applies_to_all_workspaces = false
workspace_id              = "wrkspc_00000000000000000000000"
```

Afterward the rule is enabled only in the workspaces on `workspace_ids`, and that list can contain more than the workspace you set.